**Plain pass-through proxy, no TLS inspection. Shortest path for an MCP tunnel?**

Three steps cover it for a Claude Enterprise MCP tunnel whose forward proxy leaves TLS alone:

1. Set the forward proxy's address, which the setup component and the tunnel client read from `HTTPS_PROXY`.
2. Configure the forward proxy.
3. Continue the deployment.

Nothing else is required in this case. Choosing which tunnel tokens the proxy can read, and adding its certificate authority to the images, are concerns for a forward proxy that intercepts TLS.